Which numbers in a test table should raise suspicion? A developer at a beekeeping supplier asks this after running sample questions through the shop's Claude-powered hive-care advisor. The run completed without errors, but some cells look too tidy.

For an eval of a Claude app, where each input is run through the app and graded, the `/claude-api build-eval` workflow names four patterns that are almost never real measurements:

- `cost_usd` of `$0.00`
- `latency_s` of `0.0`
- an empty `usage`
- a metric that is a flat constant across all cases

Each usually traces back to a field-name mismatch, a silent lookup failure, or a default that covered an exception. The developer scans the table for all four and, on finding any, holds the results back instead of showing them.